**Q:** Sign-in to Claude Code on Claude for Government ends with `Could not verify the gateway's TLS certificate`. We do TLS inspection. Should I just follow the hint in the error?

**A:** Not for where to put the certificate. The likely cause is that Claude Code doesn't trust the certificate's issuer, such as your TLS inspection. Add the issuer's root certificate to the device's certificate store, or to a bundle that `NODE_EXTRA_CA_CERTS` names in the managed settings, and not where the message says. That variable lives in the `env` block of the system-level settings your administrators deploy, and the sample value is empty:

```json
"NODE_EXTRA_CA_CERTS": ""
```

Restart Claude Code afterward. Claude Code in Claude for Government is in early access.